**Idle while a call still waits on you**

A session can be idle while its turn is unfinished, because a tool call is still waiting for the client's result. The Python client from the async tools tutorial for Claude Managed Agents (beta) keeps reading events in that state, whose stop reason is `requires_action`, and never exits on it. For every other idle stop reason, it prints `Session idle:` followed by the reason and stops. A normal run shows `end_turn`, and a different word there names the other stop reason behind the idle session.